A hobbyist who built a small video room for her book club is upgrading it. Her old code turned the camera on with a single call, and she wants to know whether that is still enough to show the picture.

According to the Zoom plugin's SDK Upgrade Guide, a partner-built reference in Anthropic's knowledge-work-plugins GitHub repository, video rendering in Zoom Video SDK 1.8+ takes two steps. She calls `stream.startVideo()` and then `stream.renderVideo()`:

```javascript
// Video rendering is now two-step
await stream.startVideo();
await stream.renderVideo(
  document.querySelector('#video-canvas'),
  myUserId,
  1280, 720, 0, 0, 3  // width, height, x, y, quality
);
```

The arguments to `renderVideo()` are the canvas element, the user ID, then width, height, x, y and quality. The guide's example uses a width of 1280, a height of 720, x and y of 0, and quality 3.